**Q: We're about to sign up for Claude Enterprise. I remember there being different seat tiers. Do our developers need a separate one to get Claude Code?**

On a new Enterprise plan they don't, unless your organization is HIPAA-ready. Usage-based Claude Enterprise plans have just one seat type, called the Enterprise seat, and it covers Claude Code together with Claude on web, desktop, and mobile. Its price is set per user per month, and billing is annual.

This single-seat model is what all new Enterprise plans get. HIPAA-ready Enterprise organizations are the exception: they are set up with separate Chat and Chat + Claude Code seat types instead. The tiers you remember are probably the legacy ones, which new contracts no longer offer.